**Sending MCP server data along with a message in Claude Code**

To get a document from an MCP server into a Claude Code message without pasting or describing it, a person attaches it as a resource. The steps are to type @ and select the resource, after which Claude Code includes what the resource contains in the message. Claude can also find and read resources by itself through tools built into Claude Code, but attaching one with @ is the way to be sure Claude has it.